Once per morning, a script at a restaurant reservation startup saves the log's current signed summary to a file and reuses that file as "current" until the next day. By afternoon, recently served events seem to fall outside the log.

That summary is the checkpoint of the Access Transparency transparency log (beta), a signed statement that commits to every entry so far. A stale checkpoint hides the log's present size, so newly served events look uncovered. The latest checkpoint should never be cached. The script should request it each time from the Claude Platform Compliance API with a Compliance Access Key:

```bash
curl --fail-with-body -sS \
  "https://api.anthropic.com/v1/compliance/transparency_log/checkpoint" \
  -H "x-api-key: $ANTHROPIC_COMPLIANCE_ACCESS_KEY" \
  -H "anthropic-version: 2026-10-21"
```

The key needs the `read:compliance_activities` scope, and a parent-organization key must also pass `organization_id`. Durably keeping the last verified checkpoint for later consistency checks is a separate job and remains necessary.